For reporting and analysis, Claude can pull invoiced revenue out of Sequence billing data. The revenue tools on offer include `getRevenueWaterfall`, `listRevenueJournals`, `getRevenueJournal` and `getInvoicedRevenue`. Claude gets them from the Sequence connector, the Claude marketplace integration for Sequence, which names revenue reporting as one of its key features.